**As Primary Owner, can't I change every feature setting?**

*I always thought the Primary Owner had the final say on features in our Claude Enterprise organization. Is there anything above me?*

One level sits above organization settings: platform-level overrides. Anthropic may force-enable or force-disable some features for a Claude Enterprise organization as part of its contract. Those overrides can't be changed in organization settings, so the toggles that Owners and Primary Owners use don't alter them. They are the first of four levels that determine feature access, ahead of the organization-level setting, custom role permissions, and the member's own user-level setting.